**Test connection** re-runs the test of a GitHub Enterprise Server (GHES) connection for Claude Code. It is found in the connection's **More options** menu, under **Organization settings > Git providers** at https://claude.ai/admin-settings/source-control#github-enterprise. Use it after a result saying that a second test failed or could not run; the second test is the one that connects like Anthropic-hosted cloud sessions. GHES connections are available to Team and Enterprise organizations.